When knowledge enters an agent's context can change while the amount of knowledge stays nearly the same. An inventory agent once carried 402 lines of system prompt. After decomposition it had a 15-line prompt plus 400 lines of skills that load on demand, so almost the same number of lines remained. "The difference is *when* they're in context," says the StockPilot workshop from Code with Claude 2026, which measured this result.